A hotel's booking software was redesigned a month after a receptionist recorded how to move a reservation. The developer wants instructions that make Claude check the screen as it is today before following the old recording.

The sample `<demonstration_context>` prompt in Anthropic's "Best practices for computer and browser use with Claude" (May 13, 2026) contains such instructions. This block accompanies a recorded demonstration whose screenshots have blue circles at each click. Playback is not strict replay, so the prompt has Claude compare the recording with its own fresh screenshot. The advice is written for the Claude 4.6 family and Opus 4.7. The five instructions read:

```
HOW TO USE THIS DEMONSTRATION:
1. Review all steps and screenshots to understand the complete workflow
2. Take your own screenshot to see the CURRENT page state
3. The blue highlights show which element to interact with — find it in your current view
4. Follow the same sequence of actions, adapting to any differences
5. If the UI has changed significantly, use judgment to find equivalent elements
```